A spreadsheet assistant holds long chats in which most turns are simple formatting requests, while a few demand careful financial modeling. The developer wants Claude to work harder on those few turns without losing the cached conversation.

Per-message effort fits. It changes effort, the setting that controls thinking depth, for later turns while preserving the prompt cache. To use it:

1. Include the `mid-conversation-output-config-2026-07-01` beta header in requests.
2. At the point where the change should begin, add a message with `role: "system"` inside `messages`.
3. Set `output_config.effort` on that message.

Turns after that system message use the new effort.

The feature is in beta on Claude Fable 5.1, Claude Mythos 5.1, and Claude Opus 5. It arrived on the Claude API on September 1, 2026, and on Google Cloud on September 3, 2026, for the same three models with the same header.